The traceability file is an artifact defined by SEP-2484, a Model Context Protocol (MCP) Process proposal created 2026-03-27 that has reached Final status. It is a structured YAML file named `sep-NNNN.yaml`, kept in the MCP conformance repository. For each normative requirement in a SEP's Specification section, the file either names the conformance check that exercises the requirement or documents why the requirement is excluded. A Standards Track SEP that changes observable protocol behavior needs this file alongside its conformance scenario before it can move from `Accepted` to `Final`.